A DevOps lead wants the same approval rules for people's chats and for plugins that call a server's tools from their own code. He is unsure whether plugins skip the prompts.

In Claude Desktop on 3P (third-party), each `managedMcpServers` entry can carry `toolPolicy`, an object that maps tool names to approval values:

```json
"toolPolicy": {
  "read_*": "allow",
  "delete_*": "blocked"
}
```

The values are `allow`, `ask` and `blocked`. On third-party, "Always ask" and "Blocked" stop plugins' own calls, except calls to SSH hosts. Plugins' own code can call a tool set to `allow`, or a tool that is not listed, without approval. Some built-in write tools ask by default.

To keep plugin code away from a tool, he has to list it as `ask` or `blocked`. Hooks may need "Always allow", so he should check those before tightening a rule.